**Q: I've created a federation rule through the Claude API, and now I want to attach a workspace to it and then double-check which workspaces it has. Which calls do that?**

Each federation rule has a `workspaces` path nested under it, and that path handles both jobs:

```
POST /v1/organizations/federation_rules/{federation_rule_id}/workspaces
GET  /v1/organizations/federation_rules/{federation_rule_id}/workspaces
```

Add Federation Rule Workspace is the **POST** request, which adds a workspace to the rule identified by `{federation_rule_id}`. List Federation Rule Workspaces is the **GET** request, which lists that rule's workspaces.

Adding and listing both require an OAuth access token with the `org:admin` scope, from `ant auth login --scope org:admin` or a workload identity federation rule. These beta organization endpoints do not accept Admin API keys.